**A pre-launch check for in-page scripting with Claude**

Before a deployment of Claude's browser use tool allows scripts in pages, four questions need a yes. Is the session free of credentials? Does the domain allowlist still apply? Will the returned value be treated as untrusted? Is every piece of code Claude writes being logged? These checks exist because the script is not limited to less than the page itself can do; it can use cookies, storage and same-origin requests. The member they govern is `javascript_exec`, which `browser_toolset_20260801` on the Claude API leaves disabled unless you opt in.